**Q: I'm new to memory debugging. `/heapdump` in Claude Code printed a summary in my conversation. What is it telling me?**

The summary shows how the Claude Code process is using memory. It gives the total memory, how much of that is in the JS (JavaScript) heap, and how much sits outside the heap. It also lists any leak indicators, such as a high memory growth rate or an unusually high number of open handles.

The part that decides your next step is where most of the memory lives. If it's in the JS heap, the `.heapsnapshot` file captures it and you can inspect it yourself, though you must not share that file. If it's in native memory, the snapshot doesn't capture it.